**Picking a cloud platform for an advisor setup that uses Mythos**

A team comparing the two cloud offerings for a research pipeline, in which an executor model consults an advisor model through the advisor tool, will find zero Mythos models listed on Claude Platform on AWS and three on the other. Those three are Claude Mythos 5, 5.1 and 5.2, offered via the Messages API with beta status. The platform listing them is Claude Models on Google Cloud (Anthropic managed).